Owen builds a monitoring tool for online trainers. He wants to see that shared-screen frames from Zoom keep arriving without a console line for each one, and he wants to notice when the picture changes size.

The example share renderer delegate in the partner-built Zoom plugin (Anthropic's knowledge-work-plugins repository) handles both inside `onRawDataFrameReceived`, the Zoom Meeting SDK for Windows callback for incoming frames. It returns early if the frame pointer is null, counts frames and logs every 30th one. It detects a resolution change by comparing each frame's width and height with the last values seen, which start at 0.

```cpp
if (!data) return;
m_frameCount++;
unsigned int width = data->GetStreamWidth();
unsigned int height = data->GetStreamHeight();
if (width != m_lastWidth || height != m_lastHeight) {
    std::cout << "[Share] Resolution changed: "
              << width << "x" << height << std::endl;
    m_lastWidth = width;
    m_lastHeight = height;
}
if (m_frameCount % 30 == 0) {
    std::cout << "[Share] Frame " << m_frameCount
              << " - " << width << "x" << height
              << std::endl;
}
```